**How to review an avatar-edit prompt before sending it to `nano-banana-2`**

These checks draw on the avatar guidance in the QuickDesign skill (quickdesign plugin, anthropics/claude-plugins-community). They suit a prompt that changes a user's selfie, called `@Image1`, for a UGC (user-generated content) video. The goal is to avoid regeneration, because the skill says `nano-banana-2` tends to "improve" what it regenerates by sharpening, adding professional studio lighting, smoothing skin and removing phone-selfie tells. That destroys the authenticity a UGC ad relies on.

1. **Read the opening words.** Unless the setting changes, remove compose-style triggers, which ask for a new image: "Compose a vertical 9:16 frame...", "Generate a UGC creator selfie video frame...", "Create an image of...", "Render a scene where...", "Produce a photo-realistic..." and "Build a composition...".

2. **Question any compose-style draft.** If it was written because the change felt too large to edit, ask whether a fresh frame is truly required. The change might instead be broken into smaller edits across the video's segments.

3. **Look for scene description.** When the segment shares the selfie's setting, the setting-lock principle says not to re-list scene tokens. A line like "cream walls, plant in corner, framed art on the wall, soft natural daylight" gets read by `nano-banana-2` as a new scene and re-painted, even if the selfie already contains those things, and the drift builds up.

4. **Delete quality upgrades.** Remove "photo-realistic", "high-resolution", "8K", "high definition", "studio quality", "professional photography", "sharp focus", "perfect lighting" and "magazine cover quality".

5. **Add an anchor to the original look.** Use a line such as "Match the lighting, grain, and casual phone-selfie quality of @Image1 exactly" or "Preserve the existing photographic quality and color cast of @Image1".